Before opening a mod's files for sharing, Claude in Claude Code 2.1.300 scans them for keys, and for a folder that lies outside the project it asks first; this comes from the built-in `plugin-authoring` skill. The same release stopped Managed Agents sessions from being archived or deleted without a request from the user, a change made in the `claude-api` skill.